**PHP dev here. I copied `toolUseId` from a colleague's Java code for tool confirmations. Same spelling?**

Not quite: PHP uses `toolUseID`. The Claude Managed Agents (beta) `user.tool_confirmation` event, which answers a paused tool call, spells that field `tool_use_id` in the API, `toolUseId` in Java, `toolUseID` in PHP and `ToolUseID` in C# and Go. Its value is the ID of the tool-use event you are answering.

The other field you need is `result`, set to `"allow"` or `"deny"`.

Check the call before sending. A confirmation is valid only for an event whose `evaluated_permission` (`evaluatedPermission` in PHP) is `ask`. Sending one for an event marked `allow` or `deny` gets a 400 error from the API.